AWS CloudTrail is where you can review Anthropic's use of a key held in AWS KMS for customer-managed encryption keys (CMEK). With CMEK, Anthropic asks your KMS to wrap and unwrap the data keys that encrypt your stored data, and your cloud's audit log can record those operations. Some of the CloudTrail entries are errors that are expected.